Printing one line per revision of a Claude Managed Agents agent, with an RFC 3339 time followed by a number, takes two values from each listed item. In the Go SDK, the items come from the beta iterator `client.Beta.Agents.Versions.ListAutoPaging`. The time value accepts Go's `Format` call with the `time.RFC3339` layout and lives in the `UpdatedAt` field; the number lives in the `Version` field.

```go
iter := client.Beta.Agents.Versions.ListAutoPaging(ctx, agent.ID, anthropic.BetaAgentVersionListParams{})
for iter.Next() {
    version := iter.Current()
    stamp := version.UpdatedAt.Format(time.RFC3339)
    fmt.Printf("%s  v%d\n", stamp, version.Version)
}
if err := iter.Err(); err != nil {
    panic(err)
}
```